**Q: Odd thing: when Claude started controlling my browser, the 1Password extension's interface disappeared. Did something break?**

Nothing broke. You're seeing Agentic Mode, a feature of the 1Password browser extension that protects your vault whenever an AI agent is controlling the browser.

As soon as Claude takes over, the extension locks down automatically and hides its interface. During that time Claude can use only the logins and one-time codes you approved for the current task, and everything else in your vault stays out of its reach. Those approvals come through 1Password for Claude, a beta for paid Claude plans that uses Claude Desktop on macOS with Claude in Chrome.